**Q: I came across something called Meko in the Claude marketplace. What is it?**

Meko is a plugin listed in the Claude marketplace under the tagline "Shared context for agents that work and learn together." Its listing describes it as a data-persistence cloud platform for hybrid teams, which are teams made up of both AI agents and humans. What it persists is shared context, the listing's term for agent memory, conversations and knowledge base documents. Meko keeps that context in the cloud, and agents such as Claude reach it through a remote MCP (Model Context Protocol) endpoint.